**Choosing between a host key check and a terminal test in Claude Desktop**

With a general SSH failure in Claude Desktop that matches no specific troubleshooting entry, look for a mention of a host key, meaning the key that the machine presented. Running `ssh` in a terminal is the right move for three cases: only `Connection failed`, `Connection failed:` followed by a short reason, and a couldn't-connect error that says nothing about a host key. The steps for a changed or untrusted host key apply instead when a host key is mentioned in an error titled `Couldn’t connect to <host>`, with `<host>` being the machine's name.